**On our pilot machines, not one desktop extension made it from Claude Desktop on our cloud provider to Claude Enterprise. Which setting would block all of them?**

Four conditions each stop every desktop extension from migrating. One is that desktop extensions are off for your organization. The other three are values in your Claude Enterprise configuration:

* `isDesktopExtensionEnabled` set to `false`
* `isDesktopExtensionSignatureRequired` set to `true`
* `developerModeEnabled` set to `false`

Any one of these is enough. When none applies, desktop extensions migrate automatically, apart from specific exceptions such as those installed from the extension directory and those with `"type": "uv"` under `server` in their `manifest.json`.